**Q: My Claude API app now has tools for GitHub and Slack, with more services coming. Any naming convention worth adopting before the list gets long?**

Use namespacing: start each tool name with the service it belongs to. Examples are `github_list_prs` for listing pull requests on GitHub and `slack_send_message` for posting in Slack. The advice applies whenever the tools you define for Claude span several services or resources.

A prefix keeps it unambiguous which tool to select as your library expands, where a bare name like `send_message` could belong to more than one service. The practice becomes especially important if you use the tool search feature.